claude.findahelpline.com is a directory of crisis helplines worldwide, maintained by ThroughLine, and it is where Claude users can locate services in their own region. Crisis helplines are free services staffed by trained personnel, and they exist in countries around the globe. Many of them offer support in local languages, so the directory is useful to people who live outside the United States and to people who do not speak English.